After a successful upload of a new skill version, the Claude API answers with status 200 and a JSON body whose `type` is `"skill_version"`. An example body also holds an `id`, a `name`, a `description`, a `created_at` timestamp and a `skill_id`:

```json
{
  "id": "id",
  "created_at": "2024-10-30T23:58:27.427722Z",
  "description": "description",
  "name": "name",
  "skill_id": "skill_01JAbcdefghijklmnopqrstuvw",
  "type": "skill_version"
}
```

This response from the beta Create Skill Version endpoint (`POST /v1/skills/{skill_id}/versions`) is a `BetaSkillVersion` object.